**Reasoning shows up on both sides of the token count**

When an agent on the Claude API reasons about a tool result, those tokens are first counted as output for the request that produced them. The agent then sends the response back whole, and on later requests in the conversation that thinking comes back as input. For the output side, no addition is needed: the `output_tokens` figure in `usage` already contains the amount reported as `thinking_tokens`.